**Why a pre-warm must resemble the request it prepares for**

Prompt caching on the Claude API is a prefix match: the cache key comes from the exact bytes of the rendered prompt up to a `cache_control` breakpoint. A pre-warm, a request sent early only to write that cache, is therefore useful only if it renders the same prefix as the request that follows.

The prefix depends on more than visible text. Thinking and effort settings are rendered into the prompt too. A warm-up that differs from production in either one can succeed and still write an entry that no real request reads, so such a mismatch is worth checking whenever a warmed cache is missed.

The resemblance has limits, because the pre-warm uses `max_tokens: 0` and that value is incompatible with some fields. The `output_config` object illustrates both sides. Its `effort` field can be sent and should equal the production value. Its `format` field cannot be sent, and including it yields `invalid_request_error`.

Extended thinking is the case where matching is impossible. The setting `thinking.type: "enabled"` is accepted only by Claude 4.6 and earlier models and by Claude Mythos Preview. Combined with `max_tokens: 0` it is an `invalid_request_error`, so no zero-token request can reproduce that configuration.

The zero-token form took over from an earlier workaround, a request with `max_tokens: 1`. That technique produced a one-token reply that the caller threw away. With `max_tokens: 0` the response has `content: []`, no output tokens are billed, and the purpose of the call is unambiguous. The normal cache-write charge still applies and appears in `cache_creation_input_tokens`.